Role first, reference material second, rule third: that is the order in which Anthropic's IT support prompt binds Claude to a set of help articles. The aim is retrieval grounding, where replies rest on fixed information. The material in the middle is a list of knowledge base entries on password resets and VPN access. After them comes the rule, "When helping users, always check the knowledge base first." Ahead of everything sits the role statement, which names the knowledge base from the first sentence: "You're our IT Support AI that draws on knowledge base data."